Mid-conversation system messages, a Claude Messages API feature for supported models, are HIPAA eligible. A mid-conversation system message is an entry with `role: "system"` that is appended to `messages` so that an instruction takes effect partway through a conversation while the cached prompt prefix stays unchanged. The HIPAA status applies to these messages when sent to the `/v1/messages` endpoint.